A build job sends plugin files to Claude Platform's Plugins API and the connection drops before any reply. Treating this as a clean failure is unsafe, because the server may already hold the upload, and a repeat can store the same files twice. The job should first run the stored-upload check for the endpoint that it called, Create a plugin or Create a version. That check is also due after a `5xx` status, or after an error that could be the result of the job's own retry.